A mobile app consultancy already pays for the Claude API and wants its developers' Claude Code use billed the same way. The operations lead has a list of twenty people to add and would rather not handle them one at a time.

Organizations that prefer API-based billing can set up Claude Code access through the Claude Console. The consultancy can use its existing Console account or create a new one. Users can then be added in either of two ways:

- Bulk invite them from the Console's Members page at platform.claude.com/settings/members by clicking **Invite to organization**.
- Set up SSO (single sign-on).

The operations lead chooses the bulk invite and assigns each person the **Claude Code** role or the **Developer** role while inviting. Each developer accepts the invite, installs Claude Code, and logs in with Console account credentials.